**`user_actor` in Claude Academy enrollments**

`user_actor` is the `actor.type` that marks a member as the holder of a Claude Academy enrollment returned by the Admin API. This type alone carries two more fields: `user_id`, the same ID that List members returns, and `email_address`, the member's verified address or `null` when they have none.

```json
"actor": {
  "type": "user_actor",
  "user_id": "user_01J3K4L5M6N7P8",
  "email_address": "sam@example.com"
}
```

Anthropic can add further actor types.